A ski resort's booking team has cancelled a third-party service, and its credential still sits in Claude's Slack configuration. The developer knows that the organization's attempts to add things are refused and wonders whether cleanup and a read-only audit will fail as well.

Usually they won't. In the Claude Tag API (beta, for Claude Enterprise organizations only), the restrictions on changes that some organizations have don't prevent deleting a credential or a domain entry from a Claude Tag Bundle. The checks don't apply to reads either.

The exception is an organization that uses a customer-managed encryption key (CMEK). It can get a `403` on such a deletion, and it can get a `403` with no `error_code` on any request, reads included, so error handling shouldn't assume the field exists. A restricted organization might also be unable to add the deleted credential back.